Before approving a trial of always-on code scanning, Grace, a finance lead at a manufacturing firm, asks the security team whether any of the early usage would be free and for how long.

With the Claude Security public beta announced on October 21, 2026, Anthropic offered organizations up to $25,000 in free usage credits each month for two months. The credits apply to usage through December 31, 2026. Three conditions belong in Grace's notes: $25,000 is a monthly ceiling ("up to"), the offer runs for two months, and usage after December 31, 2026 falls outside it. Anthropic's announcement also points readers to the offer's full terms, which she should read before budgeting. The beta is for Claude Enterprise customers, and admins enable it in the admin console.